**File uploads to connectors and File downloads from connectors toggles**

**File uploads to connectors** and **File downloads from connectors** are toggles under **File transfers** in **Organization settings > Connectors**. On Claude Team and Enterprise plans, an Owner must turn on one or both for connector file transfers, which use an experimental MCP extension. Some organizations can't use file transfers at all. Examples are organizations with HIPAA settings, zero data retention, customer-managed encryption keys, an IP allowlist, or a default workspace that keeps data outside the US.